After a new push, several fixes to one file are rechecked in the order they were made, each stacked on the previous one, as the patcher agent made them. Any that fail to apply or pass return to the patcher. Those that hold, and that their earlier review neither failed nor objected to, remain on offer with no model cost. They skip a fresh review unless new fixes need reviewing in that run, and the comment notes the rerun tests and the missing review. The pull request review crew in anthropics/claude-quickstarts labels these as carried from an earlier push.